A preserved-thinking fix on the Claude API can itself be an edit. On models such as Claude Fable 5.2, `thinking` signatures record the `system` prompt, the `tools` and the earlier messages, and the API requires a match when the transcript returns. A code change that alters `system`, `tools` or the opening message changes that record for any conversation already in progress, even when its purpose is to stop breakage. As a general rule, with some exceptions, running conversations should keep those three values as they were in their last successful request.